**`storage_quota_exceeded` (HTTP 400)**

`storage_quota_exceeded` is an error code that the Claude API's Create Skill endpoint, `POST /v1/skills`, can return with HTTP status 400. It appears as the value of `error.details.error_code` in the response body and means the organization has exhausted its file storage quota. To recover, delete files so that space is freed, and then retry the upload.